"Read the contracts" and "Reconcile the findings" are the two phases, or named stages, of an example workflow in Claude Managed Agents (beta). A workflow is a program an agent writes to run many agents. In the first phase the program fans out, running three agents at the same time. It then passes their results to a single agent in the second phase. This is one example only, because each workflow the agent writes has phases and agents of its own.